# Design note: running the self-hosted Claude Managed Agents demo stack with mock SSO

**Context.** We run self-hosted Claude Managed Agents on one development machine with Docker Compose and want to watch sessions in the server's console. Single sign-on is a requirement of the console, so we use the mock sign-in provider that ships with the release. It hands an administrator's token to anyone able to reach it, so this stack holds throwaway data only.

**Startup.** After making sure that nothing occupies port 8080, we select both Compose files and rebuild:

```bash
export COMPOSE_FILE=docker-compose.yml:docker-compose.oidc.yml
docker compose up --build -d
```

`COMPOSE_FILE` does not carry over between terminals. Whoever opens a new one for `docker compose` repeats the `export` line first.

**Configuration.** With the mock provider active, the file to edit for server settings is `compose.config.oidc.yaml`. We do not change `compose.config.yaml` for this variant. After an edit, we restart the server:

```bash
docker compose restart cma-server
```

**Watching a session.** The browser must be on the machine that runs the stack. The steps are:

1. Open `http://127.0.0.1:8400/`.
2. Click **Continue with SSO**.
3. Pick the demo administrator, **alice**.
4. Choose **Sessions** in the sidebar, then the session to view.

The page follows the agent's progress as it happens and also accepts messages to the agent.